**`max_concurrent_calls` and its SDK spellings**

`max_concurrent_calls` is an option of `EnvironmentWorker` and of the session tool runner, the two helpers that serve tool calls for Claude Managed Agents (beta). It concerns how many calls run at the same time. TypeScript spells it `maxConcurrentCalls`, and Go spells it `MaxConcurrentCalls`. Before either helper serves a session with async tools, in which the agent keeps working while its calls run, it has to be updated to the latest version.